**Declaring tool classes in the Anthropic Java SDK**

Tool classes, the Java classes from which the Anthropic Java SDK derives Claude API tools, must be top-level classes or `static` nested classes. The rule originates in Jackson Databind (`com.fasterxml.jackson.databind`). The SDK relies on that library to deserialize tool inputs into instances of your class, and the library cannot instantiate non-static inner classes. A nested tool class therefore carries the `static` modifier, as shown here.

```java
static class GetWeather {
    public String location;
}
```